# Worked example: budgeting time for Claude Academy's higher education courses

A team introducing Claude at a university wants to tell colleagues how much time the introductory training will take. Claude Academy's Claude for higher education collection addresses teams like this one, together with faculty, students, and researchers. The team looks up the size of three courses in it.

| Course | Lessons | Quizzes | Approximate time |
|---|---|---|---|
| AI Fluency for educators | 4 | 1 | 1.5 hours |
| AI Fluency for students | 5 | 1 | 3 hours |
| Claude 101 | 13 | 1 | 2.5 hours |

**A faculty member** who takes AI Fluency for educators and Claude 101 spends about 1.5 + 2.5 = 4 hours, across 17 lessons and 2 quizzes.

**A student** who pairs AI Fluency for students with Claude 101 needs roughly 3 + 2.5 = 5.5 hours, covering 18 lessons and 2 quizzes.

**A team member** who reviews all three courses should set aside about 1.5 + 3 + 2.5 = 7 hours for 22 lessons and 3 quizzes.

Lesson count turns out to be a poor guide to duration. Claude 101 has the most lessons, thirteen, yet at 2.5 hours it runs shorter than AI Fluency for students, whose five lessons take three hours. The shortest of the three is AI Fluency for educators, which fits four lessons and its quiz into an hour and a half.